**A pairing session over a rejected agent update**

Two engineers are updating an agent in Claude Managed Agents, and the API has answered with a 400.

**Priya:** The error type is `invalid_request_error`, and the message begins `allowed_domains.0: IP addresses are not supported...`. What is the zero?

**Marc:** A position. The message gives the name of the domain list and a zero-based index, so `allowed_domains.0` is the first entry. You put a server's IP address there. Use its hostname.

**Priya:** I expected that to show up only once the agent fetched something.

**Marc:** Domain lists are validated when you create or update an agent. They are also validated when you create or update a session, provided the request supplies `tools`. Breaking a list rule on any of those gives you this 400.

**Priya:** While I'm here, can I add `blocked_domains` beside `allowed_domains`, to be thorough?

**Marc:** Not on the same entry, because the two are mutually exclusive there. `allowed_domains` means only these hosts, and `blocked_domains` means never these hosts. Whichever you choose restricts the tool in any environment type.

**Priya:** This agent mainly needs to skip one ad host, so I'll switch to a block list.

```json
{
  "type": "agent_toolset_20260401",
  "default_config": { "permission_policy": { "type": "auto" } },
  "configs": [
    {
      "type": "web_fetch",
      "name": "web_fetch",
      "enabled": true,
      "blocked_domains": ["ads.example.com"],
      "max_content_tokens": 50000
    }
  ]
}
```

**Marc:** That shape is right. The entry sits in the toolset's `configs`, gives the tool in both `type` and `name`, sets `enabled`, and carries its settings alongside those fields.